**`assessment` depends on `status` in a plugin's `content_scan`**

`content_scan.assessment` is the verdict field of a plugin's scan result in the Claude Enterprise Plugins API, and it is filled only when `content_scan.status` is `completed`. It then holds `pass` if nothing was found, `fail` for a finding that blocks use, `unknown` if there is no verdict, or `warn`, which covers a finding that does not block use or a failed scan allowed in claude.ai. With a `status` of `processing` (the scan is running) or `errored` (no result can be reported), `assessment` is `null`.